**Quick check: Anthropic's enterprise AI approach goes foundation, then pilot, then scale. Correct order?**

Yes. Anthropic's Enterprise AI Transformation Guide names three steps in that sequence: "Lay the foundation," "Launch a pilot," and "Scale impact." The guide's wording marks the order explicitly. Organizations begin with the foundation, which covers strategy development, stakeholder alignment and governance. Next, they launch carefully selected pilots meant to show value quickly and build expertise. Finally, the pilots that succeed spread across the business by way of structured rollout programs and centers of excellence. Anthropic presents the three together as its approach to driving enterprise AI transformation at scale.